The docx skill in the resume-generator demo (anthropics/claude-agent-sdk-demos) describes a two-step process for converting a Word document to images so that it can be analyzed visually. The `soffice` command first makes a PDF, and `pdftoppm` then turns the PDF pages into JPEG images:

```bash
soffice --headless --convert-to pdf document.docx
pdftoppm -jpeg -r 150 document.pdf page
```

The second command creates files such as `page-1.jpg` and `page-2.jpg`.